**Before adding a second digest**

Sofia has taken over a customer success team and wants a weekly digest in its Slack channel. Her predecessor may have arranged something similar, and two near-identical posts would annoy everyone.

In Claude Tag, scheduled jobs are called routines. Schedules are channel state, so someone else may have set them up. Sofia checks before creating anything:

```text
@Claude what routines do you have set up in this channel?
```

Where she asks matters. When the plain-language question comes from inside a thread, Claude lists that thread's routines first and may leave out the rest of the channel's. From within a thread, she should send this command instead:

```text
@Claude !scheduled
```

If a digest already appears in the list, Sofia has no reason to create a duplicate.